MCP connector setup depends on which Claude product you use. The connector (beta) gives Claude the tools of remote Model Context Protocol (MCP) servers. In Managed Agents, the servers are declared on the agent. In the Messages API, every request carries `mcp_servers` together with a matching `mcp_toolset` entry in `tools`:

```json
{
  "mcp_servers": [
    {
      "type": "url",
      "url": "https://mcp.example.com/sse",
      "name": "example-mcp",
      "authorization_token": "YOUR_TOKEN"
    }
  ],
  "tools": [
    {"type": "mcp_toolset", "mcp_server_name": "example-mcp"}
  ]
}
```

The fragment leaves out `model`, `max_tokens` and `messages`.